**Find the mistakes: a draft Activity Feed query**

A developer wants file uploads and chat creations since April 1, 2026 from the Compliance API Activity Feed, and drafts these curl arguments:

```bash
--data-urlencode "activity_types=claude_file_uploaded,claude_chat_created" \
--data-urlencode "created_at=2026-04-01T00:00:00Z"
```

*Mistake 1: the list syntax.* Repeatable filters use array brackets and appear once per value. That holds for `activity_types[]` (hundreds of distinct types exist), `actor_ids[]`, and `organization_ids[]`.

*Mistake 2: the time filter.* A window is written with the dotted sub-parameters `created_at.gte`, `.gt`, `.lte`, and `.lt`.

The corrected request:

```bash
curl --fail-with-body -sS -G \
  "https://api.anthropic.com/v1/compliance/activities" \
  --data-urlencode "activity_types[]=claude_file_uploaded" \
  --data-urlencode "activity_types[]=claude_chat_created" \
  --data-urlencode "created_at.gte=2026-04-01T00:00:00Z" \
  -H "x-api-key: $ANTHROPIC_COMPLIANCE_ACCESS_KEY" \
  -H "anthropic-version: 2026-10-21"
```

The reply has the form `{"data": [...], "has_more": ..., "first_id": ..., "last_id": ...}`. A `claude_chat_created` entry such as `activity_01DeFgHjKmNpQrStUvWxYzAb` shows both `organization_id` (an `org_...` value) and `organization_uuid`, and describes its `user_actor` with `email_address`, `user_id`, `ip_address`, and `user_agent`. When that entry was returned alone with `limit=1`, `first_id` and `last_id` matched.

*Mistake 3: the follow-up plan.* The developer next intends to see who signed in to one organization by filtering on `organization_ids[]`. A request with that filter does not return activities that belong to an account. An organization's sign-ins and sign-outs are read with a key restricted to that organization.